Rina, a site reliability engineer, already has agent sessions running in sandboxes on her own host. She wants a policy check in front of each one and wonders whether she has to write a new process that claims work.

She does not. In the `openshell-policy` reference in Anthropic's claude-quickstarts repository (`managed-agents/self-hosted-sandboxes/openshell-policy`), the dispatcher reuses the pieces of the neighboring `../openshell` demo, which runs each Claude Managed Agents session's tools in an NVIDIA OpenShell sandbox. On the sandbox host she runs:

```sh
make dispatcher
```

That target runs `start.sh`, which launches `../openshell`'s poller and its `on-work.sh` script with `ON_WORK_HOOK=dispatcher/hook.sh` set. The poller and `on-work.sh` come from the other demo, and `dispatcher/hook.sh` is the hook where this directory admits sessions, proves policies and checks for stops.